A restaurant kitchen assistant hears about sold-out dishes all evening, but the chef asks it a question only now and then. The developer also keeps spare copies of the chat for trying out menu ideas, and wants to know which of these steps call `claude-haiku-5-5`.

On a message thread, the beta feature that holds a conversation on the server between turns, neither step contacts the API. Besides `update`, two SDK helper methods send nothing:

```python
thread.append(...)    # adds messages without sending them
copy = thread.fork()  # copies the thread
```

`thread.append(...)` stages the sold-out notices without sending them. C# and Go call it `thread.Append(...)`, and PHP calls it `$thread->append(...)`. `thread.fork()` copies the conversation, fields, and request options, and the copy makes its first request only on its first turn, when it sends the full conversation in a new create request.